**Q: I keep hearing that letting Claude search online makes its answers more accurate. Is that actually something Anthropic claims?**

Yes, with a condition on which tasks. When Anthropic introduced web search on March 20, 2025, launching it with Claude 3.7 Sonnet, it said the feature gives Claude "access to the latest events and information, boosting its accuracy on tasks that benefit from the most recent data." The accuracy claim is therefore tied to work where recent data matters. Anthropic also described web search as expanding Claude's knowledge base with real-time insights, so that answers rest on more current information.